**Q: Several of our reps have each built handy Claude skills, and they're scattered everywhere. How does Anthropic's business development team decide which ones everybody gets?**

The test is consistent daily use. John Albert, a business development rep at Anthropic, explained in an August 7, 2026 article that his team keeps its most-used Claude skills in a shared plugin. A skill is promoted into that plugin once the team establishes that reps use it consistently in their daily work. Sharing skills across the team is one of the tips Albert offers to business development teams that are getting started with Claude.